**Settling who gets routed an incident**

Mining can show that CODEOWNERS and the people who actually responded disagree, or that a single responder carried most incidents. Anthropic's oncall-kit does not let Claude guess in either case. Each flagged routing conflict is settled with the human, actual group handles are gathered so that routing targets groups and not individuals, and any concentration on one person is put to the team as a question of resilience. The `oncall-setup` skill does this in the escalation owners block of its Interview phase.